Every time an error appears in production, a non-technical product lead has to ask an engineer to find out why. The on-call engineer would like her to get that answer without him.

At Rakuten, Tanapat Ratana, leading the Applied AI Group, designed an agent for this. As Yusuke Kaji recounted in Anthropic's Q&A on Claude Managed Agents, the agent investigates production exceptions, delivers its root cause analysis to Slack, and self-improves from feedback. Ratana distributed it across teams so that non-engineers could set it up on their own products with no dependence on the engineering team. Kaji named product manager Shoko Sakamoto as one such non-engineer, and said engineers like Ratana made her work beyond her primary role possible.